**How Anthropic gauges the reach of a Claude Desktop update**

To know which organizations an update might affect, Anthropic relies on per-organization counts of the app versions, operating systems, and installer types that users run. Any configuration profile settings reported by Claude Desktop are tallied as well, using the setting names and leaving out the values. The component that records this information and logs the counts is the Claude for Government service.